An accountant at a publishing house is reconciling Claude spending caps and has two questions about one of them: what money the number is counted in, and when someone last changed it. Both answers sit on the `SpendLimit` object, which the Claude platform's organization API uses for a configured cap on metered spend.

The `currency` field holds the ISO 4217 code of the organization's billing currency, and it is the unit for the `amount` field. The amount is expressed in that currency's minor unit, such as cents for USD.

For timing, the object carries two RFC 3339 datetimes. `created_at` is the moment the spend limit was created, and `updated_at` is the moment it was last modified. The accountant reads `currency` to label her column and `updated_at` to date the latest change.